**Time a real run, then scale**

Guessing how long an eval pass takes is the wrong basis for planning a hill-climb loop on a Claude API app. Run it for real, clock it end-to-end, and scale that measurement; the result is the wall-clock figure for the budget. The budget needs one more line, because every round also spends turns on analysis. A rough allowance is enough for those per-round analysis turns, as they usually amount to little relative to the eval.